Ines maintains a code-review bot for an open-source mapping library. She upgraded its Anthropic SDK dependency, changed none of her prompts, and is puzzled that the bot no longer seems set up the way it was. Her calls pass only a prompt and nothing else.

The default system prompt, the standing instructions given to the agent, changed. In v0.0.x, the Claude Code SDK used Claude Code's system prompt by default. Since v0.1.0, the renamed Claude Agent SDK uses a minimal system prompt by default, in both TypeScript and Python. Code that relied on the old behavior has to request Claude Code's preset explicitly:

```typescript
options: { systemPrompt: { type: "preset", preset: "claude_code" } }
```

```python
ClaudeAgentOptions(system_prompt={"type": "preset", "preset": "claude_code"})
```

Ines can also pass her own text as a custom system prompt instead.